**Telling an agent what a memory store holds**

An agent can be told what an attached memory store contains through text that goes into its system prompt. In the Claude API, where creating a memory store (a named container for agent memories) is a beta endpoint, you supply that text yourself, up to 1,024 characters of free-form wording. Because the agent reads it, phrase it to be useful to the agent. Supplying it is optional, and a store without it shows `""` in responses. The field is `description`.